How does a Sorbet signature accept any typed message in Claude API Ruby SDK v2 (API version `2026-10-21`)? Writing `Anthropic::MessageParam` as the type fails to admit an instance, and the shared `MessageParam::OrHash` has been removed. `OrHash` is now defined separately on each role class, meaning `UserMessageParam`, `AssistantMessageParam`, and `SystemMessageParam`. To cover the three classes at once, write `Anthropic::MessageParam::Variants`, or `BetaMessageParam::Variants` for beta messages.